`CLAUDE_CODE_DISABLE_1M_CONTEXT` is a Claude Code option whose reach was widened in version 2.1.223. From that release it holds every Claude model with a native 1M context window to 200K, and it does so through auto-compaction. Before the change it applied only to a fixed list of models. Version 2.1.223 also added a startup warning, which appears when auto-compaction isn't holding the session to 200K.